Embedding a PDF in the request itself, with no URL and no Files API upload, calls for encoding the file first. In the Claude API's Python SDK, read the bytes, encode them, and place the string in a `document` block that enables citations. The source type for this is `base64`, paired with `"media_type": "application/pdf"`. The PDF needs extractable text, because scans without it can't be cited.

```python
import base64
import pathlib
import anthropic

pdf_base64 = base64.standard_b64encode(
    pathlib.Path("/path/to/document.pdf").read_bytes()
).decode()

document = {
    "type": "document",
    "source": {"type": "base64", "media_type": "application/pdf", "data": pdf_base64},
    "citations": {"enabled": True},
}

client = anthropic.Anthropic()
response = client.messages.create(
    model="claude-opus-5-6",
    max_tokens=1024,
    messages=[
        {
            "role": "user",
            "content": [document, {"type": "text", "text": "List the main findings."}],
        }
    ],
)
```